**Putting memories in a store and listing them with the Claude API beta**

Because a memory sits inside a memory store in the Claude API beta, adding one requires the store's identifier in the URL:

```
POST /anthropic/v1/memory_stores/{memory_store_id}/memories
```

Switching the method to GET, with the path unchanged, lists the memories instead:

```
GET /anthropic/v1/memory_stores/{memory_store_id}/memories
```

The beta reference gives these two calls the titles Create a Memory and List Memories, in that order.